# Code review: three Claude Code keys committed to the wrong file

A pull request adds this to a repository's `.claude/settings.json`, the Claude Code project settings file:

```json
{
  "pluginConfigs": {
    "deployer@acme-tools": {
      "options": {
        "api_endpoint": "https://api.example.com"
      }
    }
  },
  "appendPlugins": ["acme-audit@acme-tools"],
  "allowAllClaudeAiMcps": true
}
```

**`pluginConfigs`.** The entry is well formed: it stores `api_endpoint` for the `deployer` plugin from the `acme-tools` marketplace. The location is wrong. This key is unset by default and belongs in user or managed settings. Project and local entries are ignored, because the values are substituted into plugin hook, MCP, and LSP configurations, which a cloned repository must not be able to feed. Sensitive options don't belong under this key in any file. Claude Code stores those in the macOS Keychain, using `~/.claude/.credentials.json` when the Keychain rejects the write or the platform lacks a supported keychain.

**`appendPlugins`.** This key and `prependPlugins` order managed plugins' mods relative to user-installed ones. Claude Code ignores both in project settings, local settings, and a `--settings` file. Move the line to managed settings. User settings work only on a machine with no managed settings or `managed-mcp.json` file, and only in a session whose credential isn't a Team or Enterprise `/login`.

**`allowAllClaudeAiMcps`.** This Boolean is managed-only and defaults to `false`. A deployed `managed-mcp.json` takes exclusive control of MCP servers and suppresses the claude.ai connectors that Claude Code fetches itself, and users can't re-enable them. An administrator has to set the key to `true` in managed settings to load those connectors alongside the deployed file.

**Verdict.** Request changes, removing all three keys from the project file.